While a developer tries out Anthropic's Okta example for Claude API Workload Identity Federation, one setting on the Okta service application might have to be turned off before the example works. Before a similar change reaches production, the team should confirm that the resulting setup meets its organization's security requirements. The setting in question, adjusted while configuring client authentication, is the DPoP requirement, whose full name is Demonstrating Proof of Possession.